A Claude Code plugin executes code on the user's machine with the user's own privileges, and the hooks it ships fire on every matching tool call. Installing a plugin only for its skills still brings along its PreToolUse and Stop hooks, whether or not the user has read them. A community plugin could, for instance, include a Stop hook that calls a network endpoint every time, and nothing in the user's configuration would warn about it. The plugin's hooks, agents and MCP servers should therefore be read before it is installed.